Hana freelances across a dozen client repositories and types fast. She wants her prompt typos flagged wherever she starts Claude Code, without configuring each project.

User settings suit this, because they apply in every project she opens. Claude Code's spell checking, which underlines misspelled words in the prompt input, is off by default. With aspell, hunspell, or ispell installed and on her `PATH`, she adds this to `~/.claude/settings.json`:

```json
{
  "spellcheck": { "enabled": true }
}
```

A project's own `.claude/settings.json` would not work, since Claude Code ignores `spellcheck` there.

Should the underlines start to bother her, Hana returns to the same file and either changes `enabled` to `false` or deletes the `spellcheck` entry. A `spellcheck` setting from managed settings or `--settings` takes priority over the one in her user file.